Marta maintains firmware and works from Claude Desktop on a remote build server over SSH. A folder of vendor reference code there must stay untouched, and until now she has reminded Claude of that in every session.

Her administrator can handle this through `allowedWorkspaceFolders`, a managed configuration key for Claude Desktop, by marking the folder `ro`. Release v2.31226.0 (2026-10-08) changed the key so that in SSH sessions Claude's file tools could no longer modify a folder marked that way, matching what a local Code session does.

Two exceptions apply. The restriction is not enforced when the host runs Windows. It is also not enforced on a host that has its own Claude Code managed settings, unless those settings set `parentSettingsBehavior` to `merge`. The administrator should check the build server for both before Marta drops her reminders.